**Q: If hooking up QuickBooks drags on during setup of Anthropic's Small Business plugin, Claude can just skip the demo and go to the questions, right?**

No. The smb-onboard skill, which handles setup for the plugin, tells Claude to run the prove-value demo (one real run using the newly connected tool) after the connection and before the interview. Its gotchas file says this happens "every time, without exception," and a slow connection is exactly the case it warns about. In the file's example, Claude says, "QuickBooks is live. Let me pull your last 30 days of cash flow — takes about 10 seconds." It then runs cash-flow-snapshot, shows the results, and only afterward moves on to questions about the business.